**Service account to act as, in Claude Tag**

**Service account to act as** is an optional field on a Google Cloud identity in Claude Tag's federated agent access. When filled, it names a service account in the form `<name>@<project>.iam.gserviceaccount.com`. Default compute service accounts and App Engine service accounts aren't accepted. When the field is left empty, Claude calls Google Cloud as the federated identity itself.